Some subscribers to a farm-management tool are single growers with a few fields, and others are large cooperatives. All of them ask its Claude-based advisor about crop rotation. The developer notices that, seen from Anthropic's side, this traffic has one origin: when end customers use Claude through someone's product or platform, their requests arrive under that product's organization.

User profiles on Claude Platform separate that traffic. A user profile lets Anthropic distinguish one customer's requests from the organization's own requests and from those of other customers. The customer can be a person or a company, so the feature covers both the grower and the cooperative. The developer creates a profile for each end customer with `POST /v1/user_profiles`, receives an opaque ID beginning with `uprof_`, and sends that ID on every Claude API request made for that customer.